An organization on a Team or Enterprise plan that wants Claude Code cloud sessions executed on its own machines needs the capability enabled first. That step belongs to an Owner, who opens claude.ai/admin-settings/cloud-environments, the **Cloud environments** admin page, and changes one setting there. The capability is Claude Code's self-hosted environments, currently a public beta on those two plans, and the setting is labelled **Allow self-hosted environments**.